**Posting to and reading meeting chat from C++**

Saying "Hello from bot!" to everyone in a meeting takes three lines in the Zoom plugin's Windows Meeting SDK example: fetch the chat controller from `meetingService`, attach a listener, and call `SendChatTo` with wide-string literals.

```cpp
IMeetingChatController* chatCtrl = meetingService->GetMeetingChatController();
chatCtrl->SetEvent(new ChatEventListener());
chatCtrl->SendChatTo(L"everyone", L"Hello from bot!");
```

For messages coming in, the sender's name comes from `chatMsg->GetSenderDisplayName()` and the text from `chatMsg->GetContent()`, both written out with `std::wcout`. That reading happens in `onChatMsgNotification`, the callback overridden by the example class `ChatEventListener`.